**No response after correcting a message in Cowork**

Silence after you fix a typo in an answered message can be normal, because Claude might not reply to a correction that alters nothing. A second case is a delay: when the message launched a thread that has since been resolved, with its work stopped unfinished, your change is held until the next message in that thread and delivered with it. Both are behaviors of message edits in a Cowork project's chat, with the project coordinator on in an organization that runs Claude Desktop with its own model provider.